Live prices, tickers, order books, candles and trade history make up the public market data that Claude can reach on the Gemini digital-asset exchange. Coverage runs across spot and derivatives, access is in real time, and all of it arrives through a single connection. That connection is Gemini MCP, the plugin listed as "Gemini" in the Claude plugin marketplace on claude.com.